Choosing a name for a new spreadsheet Agent Skill comes down to which word leads. If a plain verb leads, the result is action-oriented, `analyze-spreadsheets`, which is acceptable. If the subject leads, the result is a noun phrase, `spreadsheet-analysis`, also acceptable. If a verb ending in -ing leads, the result is the suggested gerund form, `analyzing-spreadsheets`. Applying those three choices in the same order to a PDF Skill for Claude produces `process-pdfs`, `pdf-processing` and `processing-pdfs`.